Having subscribed in Google Cloud Marketplace covers only part of what a call to Claude Models on Google Cloud (Anthropic managed) requires. The subscription must be active, and setup of the project's Anthropic organization must be finished. Next, collect two identifiers, the project ID and the workspace ID. Finally, check the account that will send requests: it needs Application Default Credentials and, at the project level, the role `roles/claude.user`.